Agents built on Claude Opus 4.1 or earlier need their tool declarations refreshed before running on Claude Fable 5.2 through the Messages API. Three tools should be brought up to their latest versions: computer use, code execution, and the text editor. The editor takes two further changes. Handling for its `undo_edit` command gets deleted, and the tool is declared under the name `str_replace_based_edit_tool`.